A DevOps engineer opens a folder of hardening patches and needs to know which ones survived review. In Stage 1 (Default Attack Surface Reduction) of the Claude Security plugin's attack-surface-analysis skill, file names and the report mark the ones that did not.

Claims there are validated adversarially by a clean agent, one that sees none of Claude's reasoning. Only confirmed candidates enter the report and the counts, while refuted and unresolved items are recorded separately. When a gate's claim of zero behavior change is refuted, the gate is dropped or reworked. Either way its patch file gets a `refuted-` name, and the report names it as not to be applied. A reworked gate is a new patch file, and its claim goes to a fresh clean agent. A gate left unresolved is delivered with an `unresolved-` name and counted nowhere.